A backend developer at a ticketing startup has spent an hour hunting through the `anthropic` Python package for an option that sends its traces to his monitoring tool.

No such option exists. The Claude SDK has no exporter settings of its own. It emits spans (tracing is in beta) into whatever OpenTelemetry provider he registered, so exporting is standard OpenTelemetry configuration, such as `BatchSpanProcessor(OTLPSpanExporter())` on that provider. He sets these variables before the process starts:

```bash
export OTEL_EXPORTER_OTLP_ENDPOINT="http://localhost:4318"
export OTEL_EXPORTER_OTLP_HEADERS="authorization=Bearer <token>"
export OTEL_SERVICE_NAME="ticket-service"
```

The endpoint is a base URL, and the exporter appends `/v1/traces`. `http://localhost:4318` is the default OTLP/HTTP port of a local OpenTelemetry Collector. The headers variable takes comma-separated key=value pairs and matters only if the backend needs authentication. The service name is optional and overrides the Resource set in code.